A mismatched topic can stop a user from joining a Zoom Video SDK session, according to the troubleshooting reference that comes with the video-sdk skill of the Zoom plugin for Claude. The advised check is to confirm that the topic is an exact match. The join error that the reference links to this possible cause is "Session not found".